# The logic behind the shutdown sequence for EFS customer-owned storage

Enterprise Frontier Safeguards (EFS), which is in beta, offers customer-owned storage: a workspace's Sealed Safety Data is kept in a bucket in the customer's own cloud account. Leaving such a bucket on Google Cloud follows a fixed order, and skipping ahead can lose data.

**Safety Cases come first.** A team that reviews Safety Cases in its bucket answers them by creating response files there. If the workspace's bucket is changed or removed first, Anthropic might not read the response file. The team therefore responds to every open Safety Case in the workspace and waits until those cases close.

**The workspaces move next.** Every workspace has to be taken off the bucket. On Claude Models on Google Cloud (Anthropic managed), neither canceling the subscription nor deleting the project does this, so the whole sequence has to be finished before either action.

**The writes are then checked.** Test requests with no sensitive data go out from each workspace, and the team lists the bucket until no new objects arrive.

**Access goes last.** An end to writes is not an end to Anthropic's use of the bucket. Anthropic still needs access to read what is stored and to delete what has expired. The team stops any pipeline that applies the Terraform setup file, talks to the Anthropic account team, and waits for an answer. Once the account team confirms that Anthropic has stopped using the bucket, the team removes Anthropic's grants and nothing else.

Disabling the bucket's encryption key is no substitute for that last step. Anthropic's accounts can still list and delete objects with the key disabled, so the access does not end.